# Troubleshooting Briefing: Three nf-core/rnaseq Problems

The nf-core/rnaseq reference page for version 3.22.2, part of the nextflow-development skill in Anthropic's Bio-Research plugin, lists three problems and the responses it recommends.

**The STAR index fails.** For a failure in building the index used by the STAR aligner, the page offers two options. Memory can be increased:

```bash
--max_memory '64.GB'
```

Alternatively, a pre-built index can be handed to the pipeline with `--star_index`.

**The alignment rate is low.** Two checks are advised. The first is to verify that the genome matches the species of the samples; the values listed for the `--genome` parameter are `GRCh38`, `GRCh37`, `mm10` and `BDGP6`. The second is to look at FastQC for adapter contamination.

**Strandedness detection fails.** Each sample in the samplesheet, the CSV file of inputs, carries a strandedness value. The recommended value is `auto`, under which strandedness is inferred from the data. When that detection fails, the page advises specifying the value explicitly, and it gives this form:

```bash
--strandedness reverse
```

The four accepted samplesheet values, with the protocols that the skill's reference associates with each, are as follows:

| Value | Meaning in the skill's reference |
|---|---|
| `auto` | Inferred from the data (recommended) |
| `forward` | TruSeq Stranded and dUTP protocols |
| `reverse` | Ligation-based protocols |
| `unstranded` | Non-stranded protocols |